Priya, a data analyst, has been copying questions from her Python scripts into a terminal by hand, and she wants her own program to drive Claude Code instead. The Claude Agent SDK for Python fits this goal, because it lets Python code send prompts to Claude Code and read the responses.

Her first check is the interpreter version: the SDK requires Python 3.10 or later, so an older environment has to be upgraded first. She then installs the package with pip:

```bash
pip install claude-agent-sdk
```

The package name and the import name are spelled differently. The name given to pip uses hyphens (`claude-agent-sdk`), while the module imported in Python uses underscores (`claude_agent_sdk`):

```python
from claude_agent_sdk import query
```

Here `query` is the SDK's async function for querying Claude Code.